Custom tools named `ant__...` block the creation of new sessions in Claude Managed Agents (beta). The request is refused with a 400 when such a tool is present on the session's agent (after any overrides are applied), on an agent in its roster of delegates, or on an agent in `workflows.predefined_agents`, the list used by dynamic workflow runs. Sessions that already exist are not stopped and go on.